A Python tool for podcast producers asks Claude to save long show notes through a function call. One day the saved notes stop in the middle of a sentence. The arguments looked like an ordinary object, so the code ran the function without complaint.

The tool definition has `eager_input_streaming: True`, the Claude API setting that streams a tool's input while it is generated. With that setting, a tool input that gets cut off comes back from the Python SDK's tolerant parser as a partial object. The way to detect this is the message's `stop_reason`, which equals `max_tokens`.

```python
response = stream.get_final_message()
if response.stop_reason == "max_tokens":
    raise RuntimeError("output truncated; tool not run")
```

Here `stream` comes from `client.messages.stream(...)`, and the check sits before any tool executes. Malformed JSON is a separate risk that can also yield a silently truncated object, so the parsed input needs validation too.